A developer who wants Claude Agent SDK for Python transcripts kept in S3, Redis or Postgres will not find a packaged adapter in `claude-agent-sdk`. What the repository offers is reference code to copy: one adapter per backend under `examples/session_stores/`, each implementing the `SessionStore` protocol. After copying, the developer installs the backend's client library separately and runs `run_session_store_conformance` against the result. Because these files were written for interface validation and receive no maintenance as production code, they should be treated as a starting point. They are known as the `SessionStore` reference adapters.